The `server` and `claude` files downloaded from `downloads.claude.ai` are the remote server and Claude Code that administrators preinstall on Linux hosts for Claude Desktop SSH remote sessions. Their contents must stay exactly as downloaded when they are installed in `/usr/libexec/claude-desktop-ssh`. If the files reach hosts through a packaging process, turn off any step in it that strips or rewrites programs.